**Handing work to a plugin agent or skill**

A Claude Code plugin command that needs specialized knowledge, or that has a complex task to delegate, asks for the component by name in an ordinary sentence. For knowledge, the wording is "Use the [skill-name] skill to ensure [requirements]." For delegation to a plugin agent, it is "Launch the [agent-name] agent for [task description]." The bracketed parts are placeholders to fill in. The command-development skill in Anthropic's plugin-dev plugin lists these two sentences as the skill reference pattern and the agent invocation pattern.